An editor reviewing a Word agreement has a markdown copy open and is tempted to note each fix as "line 212" or "line 340". The docx skill, one of the real-world examples in Anthropic's November 2025 article "How to create Skills", warns Claude against this: "DO NOT use markdown line numbers", because they don't map to the XML structure inside the .docx, where tracked changes are actually written. The skill recommends four other ways to locate a change. Section or heading numbers work, such as "Section 3.2" or "Article IV". Paragraph identifiers serve when paragraphs are numbered. Grep patterns, meaning text searches built on unique surrounding text, are a third option. The last is document structure, with descriptions such as "first paragraph" or "signature block".